**Setting up a self-hosted sandbox without a prebuilt worker**

On Claude Models on Google Cloud (Anthropic managed), running an agent's tools on your infrastructure means writing the worker yourself. Setup for Claude Managed Agents (beta) therefore differs from the Claude API: no environment key is generated, and the worker host gets no `ant` CLI. Keep the CLI or an SDK on your own machine, where the session and stats steps run. Start your worker with the environment ID. Using Google Cloud credentials, it talks straight to the Environments Work endpoints.